**Ten repetitions, and the uncertainty remains**

Raising the number of runs per prompt from two to ten can leave part of an eval's noise fully intact. It happens when all ten runs of a Claude app share one generated artifact that the runner created a single time. Randomness downstream of that artifact gets averaged out, but the luck of how the artifact itself came out is sampled only once. That leftover component is build variance, which reps over a reused artifact cannot shrink.